To avoid needing multiple design or translation tools, a manga localization workflow can integrate translation into the design process itself by applying the translations to the images. The result, as Anthropic's case study reports it, is a simpler and more efficient workflow with fewer intermediary steps. This is the approach of Orange, the startup that localizes digital manga with Claude.